**Could `state` ever come back as a list? I'm picturing a Compliance API Security posture attestation that has both expired and lost its matching setting.**

It is always a single value, either a string or `null`. When several reasons end an attestation's effect, the response gives the first that applies, in this order:

1. `check_passing`: the check passes, so there is no risk to accept.
2. `setting_changed`: the check fails on a value other than the one whose risk was accepted, or the accepted risk was already recorded as ended.
3. `review_due`: the end date has come.

In your scenario, with the check failing on a new value after the end date, `state` is `setting_changed`. If the new value passes the check, it is `check_passing`. A filter on `review_due` alone therefore misses some attestations whose end date has come.